**I wrote my error handler assuming every authentication problem returns 401. So a 404 from the Claude Desktop Admin API config endpoint can't be about my key, correct?**

That assumption fails here. The Admin API's `desktop_config` endpoint, which serves the Enterprise Admin Console configuration for Claude Desktop, splits key problems across statuses. Leaving out the `x-api-key` header, or sending a malformed key in it, yields `404`. The `401` status covers a key that is unknown, deleted, disabled, or expired. On a `404`, have your handler confirm that the header is present and holds the complete key:

```bash
curl -sS --fail-with-body https://api.anthropic.com/v1/organizations/desktop_config \
  -H "x-api-key: $ANTHROPIC_ADMIN_KEY" \
  -H "anthropic-version: 2023-06-01"
```

A key created in a different organization also returns `404`.